**How do I cut off claude.ai's access to my QuickDesign account?**

You have two ways, and both are available at any time. You can revoke the tokens from your QuickDesign account settings, or you can remove the QuickDesign connector in claude.ai, where connectors are found under Settings, then Connectors. The QuickDesign skill's documentation lists both options in its privacy and scope notes. The tokens in question are the ones claude.ai received when you clicked Allow on QuickDesign's OAuth consent screen while connecting to its remote MCP server, `https://app.quickdesign.io/api/mcp`. They are scoped to `aud: 'mcp'` and are distinct from your regular QuickDesign CLI and web JWTs.